`"max_tokens"` as the `stop_reason` marks a Claude Messages API response that was cut off at the request's token limit. If it contains an incomplete tool use block, retry with a higher limit. For requests without strict tools, this Python check decides:

```python
if response.stop_reason == "max_tokens":
    if response.content[-1].type == "tool_use":
        response = client.messages.create(
            model="claude-opus-5-6",
            max_tokens=4096,  # Increased limit
            messages=messages,
            tools=tools,
        )
```

With strict tools, retry after any such stop, because the response can omit the cut-off call. Requests that enable Resumable Messages (beta) follow that feature's steps instead.